Code that rewrites conversation history before the next Claude API request can change a thinking block, shift its position, or remove it from a run of blocks. Assistant turns need to go back precisely as received, along with any `redacted_thinking` blocks. When they don't, check earlier assistant turns as well as the newest one, despite the wording of the 400 error that results:

```text
messages.{i}.content.{j}: `thinking` or `redacted_thinking` blocks in the latest assistant message cannot be modified. These blocks must remain as they were in the original response.
```